**Q: Our team uses Bonusly, and a coworker told me the Bonusly plugin in the Claude plugin marketplace is just some unverified community upload. Is that true? And what is it even for?**

Your coworker is mistaken about its status. The Bonusly plugin's listing in the Claude plugin marketplace, at claude.com/marketplace/plugins/bonusly, carries the label "Anthropic verified."

As for its purpose, the listing describes it as "Bonusly recognition, rewards, and reporting tools for Claude Code." That means the plugin covers three areas of Bonusly: recognition, rewards, and reporting. Claude Code is the product that the listing names as the place where these tools are used.